# Stacking skills in one Claude Code message

A skill is a `SKILL.md` file of instructions that you can run in Claude Code by typing `/` and its name. Text typed after the name reaches the skill through the `$ARGUMENTS` placeholder. At the interactive prompt in your terminal, a single message can open with several skill names in a row, which is called stacking:

```
/write-tests /fix-issue 123
```

This line loads both `write-tests` and `fix-issue`, and each one receives `123` as `$ARGUMENTS`.

## How the line is read

Claude Code works from left to right. It expands the first skill and at most five more behind it, so six skills is the ceiling. The first token that is not an inline, user-invocable skill stops the expansion. That token, together with the rest of the line, becomes the argument text, and every expanded skill receives it.

Two kinds of skill also end a stack:

- A skill that runs as a forked subagent instead of inline, such as `/code-review`.
- A skill whose own arguments may begin with another command, such as `/loop`.

Consider `/write-tests /fix-issue /code-review 123`. The first two skills expand. `/code-review` is not expanded as a third skill, and both loaded skills get `/code-review 123` as their arguments.

## Where stacking is unavailable

Stacking belongs to the terminal prompt. When the same message goes through the Agent SDK or `claude -p`, Claude Code loads only the first skill and hands it the remainder of the line. Sent that way, `/write-tests /fix-issue 123` loads `write-tests` with `/fix-issue 123` as its arguments.